# The Flutter troubleshooting guide in the Zoom plugin for Claude

Anthropic's knowledge-work-plugins repository on GitHub contains a partner-built Zoom plugin, a Claude plugin for planning, building and debugging Zoom integrations. One of its skills deals with the Zoom Video SDK, and that skill includes a troubleshooting guide for Flutter apps, titled "Common Issues". The guide treats seven kinds of trouble: join failures, SDK initialization failures, event callbacks that are handled inconsistently, media controls, platform-specific issues, one Android compile error, and connection issues with ADB (Android Debug Bridge, the `adb` command-line tool) on a physical device.

Three of these topics show how the guide pairs a symptom with a short list of checks.

**Joining a session.** An app enters a session by calling `joinSession`. When the join fails or stalls, the guide has the developer validate how the JWT (JSON Web Token) is generated and when it expires, make sure that `sessionName` and the join config fields are valid, and verify that SDK initialization completed before `joinSession` was called.

**Media controls.** If the controls appear inconsistent, the first check is the state of the permissions: camera, mic, and storage where needed. Helper availability should be checked again after a session reconnects. The guide also asks for event-driven status updates in place of optimistic UI assumptions, meaning that the interface follows events rather than presuming that an action succeeded.

**Platform-specific issues.** A Flutter app also has native setup for iOS and Android. The guide says to confirm that this native setup and the package versions match, and to rebuild clean whenever plugin or native versions change.